Hannah, a startup founder, is thinking about how much responsibility to hand to an AI model. She can picture it taking notes or offering suggestions, but she wonders whether anyone has described giving it a say in what gets built and how teams line up their work.

The Code w/ Claude 2026 session "Claude & the self-driving company" describes such an approach. In it, Claude guides three things: product roadmaps, project planning and coordination. The session says Claude does so with real authority. This role sits alongside the session's broader theme of making company operations fully legible to Claude, through a single append-only log (a record that is only added to) of all unstructured activity such as coding sessions, Slack and calls. For Hannah, the session names the areas where Claude holds that authority in this approach.